The `ai-readiness` skill in Anthropic's anthropics/financial-services repository ends with one page for the operating partner, in five parts. It gives the top 5 opportunities across the portfolio with owner and 30-day first step; 2-3 replay playbooks that hit multiple companies at once; a one-line Go or Wait per company, with what unblocks each Wait; a "What we're NOT doing" list; and aggregate EBITDA contribution, split between Year 1 quick wins and Years 2-3 scale. The not-doing list holds opportunities that looked good on paper but failed a gate, so the operating partner need not relitigate them every quarter.